An IT assistant at a language school has inherited the school's account at Muumuu Domain, GMO Pepabo's domain registration service. He needs to know which tools deal with addresses the school already holds, as opposed to buying new ones.

In GMO Pepabo's MuuMuu Domain plugin for Claude, five tools concern owned domains and their nameservers:

- `list-me-domains`
- `get-me-domain`
- `update-me-domain`
- `get-me-domain-nameservers`
- `update-me-domain-nameservers`

GMO Pepabo describes the plugin as letting users review their domains with expiration dates, check details, view and update nameservers, and turn auto-renewal on or off. DNS records and new purchases have separate tools in the same plugin, so for an inventory of the school's domains and a look at their nameservers, these five are the ones he needs.